**Which events do I need to reconstruct where each Managed Agents workflow stands? I'm building a status dashboard from the event history.**

Six event types cover it in Claude Managed Agents (beta). A workflow run is one execution of a program the agent wrote to coordinate other agents, and its state comes from `workflow_run.created`, `workflow_run.status_running`, `workflow_run.status_idle` and `workflow_run.status_ended`. Progress through the run's phases comes from `workflow_run.phase_started` and `workflow_run.phase_ended`.

Two cases need care on a dashboard. A run that paused after an interrupt might still appear to be running, so that label isn't certain once the session has been interrupted. And if a run has no status event so far, it hasn't begun running.